**I turned off SFTP on our server three days ago, and a colleague on Windows can still attach files in her Claude Desktop SSH session. I thought attachments stop immediately without SFTP. Did my change not apply?**

Your change may well have applied. Starting with Claude Desktop 4.23118.0, some SSH remote session connections from Windows devices don't go through the host's SFTP service for image and document previews, file attachments, the Changes pane, plugins copied from the device, or file downloads. On such a connection, those features can carry on for up to seven days after SFTP is turned off or stops working. A connection that stays open can keep them even longer than seven days. Your colleague's working attachments are therefore consistent with SFTP being off.